Building an inbound support assistant that hands billing questions to a human, summarizing the most common reasons behind the last 10 calls, flagging what went wrong across an Appointment Booking agent's last 100 calls, and spotting mismatches between assistants and phone numbers are four typical jobs on the Synthflow voice-agent platform. The last can be phrased as "Audit my workspace: which assistants have no phone number assigned, and which numbers are unused?" All four appear as example prompts on the listing for the Synthflow plugin for Claude.